Leila's Administrative Law course is taught by someone who joined the faculty this semester. No old finals from this professor exist, and Leila still hopes for a hint about what the exam will stress.

She turns to the exam-forecast skill in the claude-for-legal law-student plugin, which normally analyzes a professor's past exams and forecasts likely emphases. Because its method depends on those past exams, it has a set response for this case. When the professor is new and no past exams are available, the skill cannot forecast, and it tells Claude to say so. Claude then falls back to a syllabus-based answer only: "these are the subjects covered." Leila gets a list of the subjects her course covers, drawn from the syllabus, rather than a forecast of which ones the professor will favor.